**Which AI features are in Humach's mAI Pilot?**

The Claude customer case study on Humach lists five AI functions in mAI Pilot, the company's customer experience platform, through a solution powered by Claude in Amazon Bedrock:

- Digital Voice Agent
- Live Agent Assistance
- Custom Language Models (CLMs)
- Sentiment Analysis
- Content Classification

According to the study, this solution lets Humach offer a fully integrated, AI-powered customer experience platform without relying on multiple vendors or technologies.